# Whose identity Claude uses on a custom MCP server

When Claude Tag calls a custom MCP server that requires authentication, an admin chooses one of three arrangements: **Sign in**, **Fixed headers**, or **Plugin and credential**.

Under **Sign in**, an admin signs in to the server a single time, and from then on Claude acts as the account that was used. The admin clicks the sign-in button on the **Sign in** tab and uses an account made for Claude, for instance a service account. This account requires access to the MCP server only; it does not require access to Claude. The sign-in has to be finished in the same browser in which it was started.

Under **Fixed headers**, no one signs in. Claude places an API key or token in a request header instead. The admin selects **Fixed headers**, enters the header with a key or token belonging to an account made for Claude, and clicks **Connect**. The form looks different when Claude detects that the server needs no sign-in: the tab is then named **No sign-in**, and the header is entered under **Additional headers (optional)**. This arrangement leaves one maintenance task with the admin, who must replace the value by hand if the key or token expires.

Under **Plugin and credential**, two objects share the task. A plugin declares the server, while a custom connector stores a credential of some other type, with **OAuth 2.0 client credentials** as one example. It is the arrangement for servers that neither of the first two methods fits.